**Why a fast Claude voice assistant can sound disjointed**

If a voice assistant built with Claude and ElevenLabs starts speaking quickly yet its rhythm, stress and intonation (its prosody) break at each sentence boundary, the text-to-speech model may be working without knowledge of the upcoming text. Each sentence is then voiced as if it stood alone. The Claude Cookbook notebook "Low latency voice assistant with ElevenLabs" calls this the disconnected audio problem, and the approach that causes it is sentence-by-sentence synthesis of Claude's streamed reply, shown there with `eleven_turbo_v2_5`.